`order` sets the sort direction on the Claude Compliance API's local session messages endpoint, where Claude Enterprise organizations read transcripts of sessions on users' machines. With no value, the oldest message comes first; `order=desc` reverses that. Paging follows the `page`/`next_page` scheme of the local session list endpoint. A cursor belongs to the session and sort order that produced it, and using it with a different session or `order` returns 400 as an invalid cursor.

```bash
curl --fail-with-body -sS \
  "https://api.anthropic.com/v1/compliance/apps/sessions/local/clls_01HxKpLmNoPqRsTuVwXyZaBc/messages?order=desc" \
  -H "x-api-key: $ANTHROPIC_COMPLIANCE_ACCESS_KEY" \
  -H "anthropic-version: 2026-10-21"
```